**Swapped Claude models, changed only the model name, never set `effort`. Is the effort level the same as before?**

It may have moved. Default effort differs by Claude model, so a request that leaves `effort` unset takes whatever default the new model has. After a model change, that can be a level higher or a level lower than what you were running, even though the rest of your request is identical.

When you profile costs across the swap, look up the default for both the old model and the new one in current documentation. Effort is a setting that trades cost for intelligence, so a silent shift in level matters when you compare the two models' spend and quality.